**Q: I work on a support team, and honestly I'm curious. What does Decagon's CTO think AI agents will mean for people like me, and for everyone else?**

Ashwin Sreenivas, CTO and co-founder of Decagon, which builds Claude-powered support agents, made a forecast for three groups in Anthropic's case study. Human support agents, he said, can move away from repetitive questions and focus on building relationships and solving complex problems that require empathy and nuanced understanding, a shift he called positive. Consumers, he predicted, will have hyper-personalized, on-demand support "even at 2AM on Christmas morning." Businesses, in his view, can finally give all customers a white-glove experience without breaking the bank.